User messages and `tool_result` blocks carry different kinds of file content in a Claude API application that appends context instead of rewriting earlier turns, the pattern that preserved thinking calls for on models such as Claude Fable 5.2. A user message can hold a file that the user expects Claude to follow. A `tool_result`, the block that returns a tool's output, is the sole place for text the user wouldn't expect Claude to trust, such as stored memory or a file that other people can edit.